Model choice is open, while the API and the source type are fixed: two platforms handle PDFs for Claude on those terms. Every model can be used, the PDF must arrive as a base64 source (the file's encoded contents placed in the request), and the only API with listed availability is the Messages API. The platforms in question are Claude Models on Google Cloud (Google managed) and Amazon Bedrock (bedrock-runtime).